The script that tags a restaurant owner's supplier invoices in Gmail worked last month, but this morning it fails to sign in to his account after he reorganized some folders on his laptop.

Authentication problems in the Accounting Email Listener, a Python script in the email-agent demo of the anthropics/claude-agent-sdk-demos repository, have two fixes. The first is to make sure that `credentials.json`, the OAuth credentials file from Google Cloud Console, is in the correct location, which is the email-agent directory. The second, if needed, is to delete `token.pickle`, the saved Gmail authentication token, and re-authenticate. He starts the listener with `source venv/bin/activate` followed by `python accounting_email_listener.py`. Both files contain sensitive data and must stay out of version control.